A locksmith academy has Claude write course modules. One module paused mid-paragraph, the app sent a request to continue it, and that request was refused after the unfinished paragraph had started coming back. The developer opened a ticket with finance asking whether the reason for the refusal decides what the academy owes.

It doesn't in this case. The app uses Resumable Messages (beta), where a resuming request continues a paused turn and the API replays the incomplete block, the one cut off at the pause. If a resuming request is refused after that replay has begun, the rates for a refusal partway through the response apply, whatever the refusal category.

The academy pays for that request's input and for any new output. Its cost tracking needs no branch on refusal category for this situation, only a record of the refused request's usage.